# Reference card: editing a live deployment, and when each edit takes effect

Sessions take a copy of certain settings at the moment a scheduled deployment starts them. A scheduled deployment is the Claude Managed Agents resource (beta) that launches agent sessions on a cron schedule, and this copying rule explains what an update does and doesn't touch.

| Edit | What to send | Effect |
|---|---|---|
| Change the spending cap | A new `budget` object | Runs started afterward use it |
| Remove the cap | `"budget": null` | Can be reversed by setting a budget again |
| Turn async tools on | `async_tools` set to `{"type": "enabled"}` | Applies from the next run |
| Turn async tools off | `async_tools` set to `{"type": "disabled"}` | Applies from the next run |
| Send `null` for `async_tools` | Not accepted | 400 error |

**Sessions in progress.** A running session holds on to the cap it began with. To adjust that cap, change it through the session itself, not through the deployment.

**Spelling null for the budget.** Python uses `budget=None`, TypeScript `budget: null`, Ruby `budget: nil`, Java `.budget(Optional.empty())`, C# `Budget = null`, and the CLI `--budget null`. A deployment differs from a session here, because a deployment whose budget was removed can receive a new one later.

**Two fields, two conventions.** Null clears `budget`, while `async_tools` needs the explicit `disabled` value. Both fields are accepted on create as well as on update. Async tools can add runtime and token costs to every run.

**Model checks.** The API inspects the agent's models at two moments: when async tools are switched on, and when the agent is changed while they are on. A model without async tool support causes that request to fail with a 400 error.